The RavenDB MCP diagnostics server, a local and read-only plugin in the Claude marketplace, masks connection-string secrets in the JSON it returns. When an AI agent inspects a RavenDB cluster through the server and a result includes a connection string, the secrets in that string are masked in the JSON that comes back.